# Practice problems: batching and placing async tool results

These problems concern async tools on the Claude API, where a custom tool call gets a running result first and late results afterward.

**1. A build job produces two updates. Can they go out as two `user` messages in a row?**
No. The API merges consecutive `user` messages, so the updates would land together. A call gets one result per message, and a response from Claude has to come between any two results for the same call.

**2. "Compiled" (running) and "Packaged" (completed) are both waiting for `toolu_01`, whose first running result was sent earlier. Write the block.**
Join the texts with a line break and take the `status` of the newest output:

```json
{
  "type": "tool_result",
  "tool_use_id": "toolu_01",
  "content": "Compiled\nPackaged",
  "status": "completed"
}
```

Joining is for late outputs. A late output is never merged into the call's first running result.

**3. A result becomes ready while a request is in flight. When is it sent?**
In the message that follows the response to that request.

**4. That response calls `wait` as `toolu_02`. Where does the result go?**
In the same `user` message as the answer to the wait call, whose recommended `content` is `A result arrived.` The same placement holds after any response with tool calls. If the response has a server tool call or an MCP connector call still lacking a result, separate handling applies.

**5. A slow tool returns `tool_reference` blocks. Can it answer with a running result and send them late?**
No. Neither running nor late results may contain those blocks. Let the tool finish, then send the blocks in a single final result that is the call's first result.